Users' earlier work in Claude Desktop can come along when an organization moves to Anthropic-hosted configuration, although the default behavior varies with the organization's inference provider. Timing matters for devices that carry an existing Claude Desktop configuration: the migration should be prepared before the first person signs in. These points apply when moving a Claude Desktop 3P deployment onto the Enterprise Admin Console.